To collect the artifacts they have made in Claude under a username of their own choosing, a subscriber to the Claude Pro plan can create a Claude profile. The feature is in beta. Whether the profile can be public depends on location, because some regions don't have public profiles.